**Will the strictest egress setting stop ICMP?**

*If I pick `closed` for self-hosted Claude Managed Agents on Kubernetes, ping out of a sandbox is dead too, yes?*

That depends on your network plugin. Some plugins, such as kube-router in k3s, let pings bypass network policies. On such a cluster, sandbox code can put data in a ping to any address, whichever `egress.mode` you set in `cma-values.yaml`.

Test it between two running sandbox pods in which no session has run a command:

```bash
kubectl -n cma exec <first-pod-name> -c worker -- ping -c 2 -W 2 <second-pod-address>
```

Only `100% packet loss` shows that pings are blocked. Any other error proves nothing, so fix it and run the test again. An answer means that you need to block pings on the sandbox nodes.